A wealth adviser has several client meetings next week and spends the evening before each one gathering account notes, performance figures and slides. She wants one add-on for Claude that covers this preparation. Meeting Prep Agent, a plugin listed in the Claude marketplace on claude.com, is aimed at that job. Its listing describes it as a "Briefing pack before every client meeting".

The plugin includes five components. client-report generates client-facing performance reports, client-review prepares material for review meetings, and investment-proposal creates proposals for prospective clients. pptx-author produces a .pptx file on disk, and meeting-prep-agent builds the briefing pack itself. The listing page, at https://claude.com/marketplace/plugins/meeting-prep-agent, has an "Add to Claude" button.